Every night, a job at a travel booking startup is supposed to pull token consumption and spending figures into a report. The developer gave it a service account with one of the predefined Claude roles, and the reporting calls aren't allowed.

The startup uses Claude Models on Google Cloud (Anthropic managed), where Anthropic runs the Claude API and Google Cloud handles access and billing. Three predefined IAM roles exist for it. Just one of them, `roles/claude.admin`, allows the usage calls, the cost calls, and calls to the Safety Cases API (beta). The other two roles don't permit them.

The fix is to grant `roles/claude.admin` to the identity that runs the nightly job. The developer should also confirm that the job sends these requests to the base URL without the workspace, because the usage and cost endpoints and the Safety Cases API use that form.